Plans and upgrades are the subject of three tool names in a personal finance plugin for Claude. Getting the current plan matches `billing__get_current_plan`, listing the plans matches `billing__list_plans`, and upgrading matches `billing__upgrade`. These are the billing tools of Era Context, and they account for three of the 24 tools shown on its Claude marketplace page.